**I make a lot of decks and I'm curious how the Slideworks plugin for Claude puts one together. Am I right that it picks layouts slide by slide and then adds the deck in one go?**

Yes, that matches the process that the Claude marketplace listing for Slideworks describes. The listing names three steps. First, for each slide, the plugin browses the reference slides and core layouts in Slideworks' curated library. Second, it renders the deck on the Slideworks master. Third, it inserts the deck once. The listing's own words are that it "browses its reference slides and core layouts for each slide, renders the deck on the Slideworks master, inserts it once." So the browsing happens per slide, while the insertion is a single step for the deck.